The Claude API lets a platform create and mark a customer's user profile for Enterprise Frontier Safeguards (EFS). When the customer has no user profile yet, the platform creates one first. It then marks the profile as eligible, using the same request that marks a profile for zero data retention (ZDR). A shorter path exists as well: creating the profile and marking it can be combined into a single request.